To sync tasks and check memory in Anthropic's productivity plugin, a user runs `/productivity:update`. For a deep scan of all activity, the same command takes a flag and becomes `/productivity:update --comprehensive`. Users are pointed to these two commands by the plugin's `start` skill, which mentions them when it finds the system already initialized and again in its closing report, where it recommends the update command to keep things current.